**Leaving the opening of a cached prompt alone**

Prompt caching on the Claude API reuses a prefix only when it is identical to what was cached, in the order `tools`, `system`, `messages`. Rewriting either of the first two parts on turn twenty breaks the match from that level on. The safer route is to resend both unchanged and put the new direction at the end of the history. The vehicle for that is a mid-conversation system message, written with `{"role": "system"}`, and it can be used only if the model supports such messages.